**Q: I've built plenty of integrations, but Zoom auth is new to me, and I also want Claude talking to Zoom over MCP. Which Zoom Plugin skills cover those?**

Two setup skills in the Zoom Plugin (partner-built/zoom-plugin, anthropics/knowledge-work-plugins) match those needs. For authentication, use `skills/setup-zoom-oauth/SKILL.md`, which chooses the auth model and the redirect flow. The README exposes it as `/setup-zoom-oauth` and mentions that it also covers scopes for a Zoom app. For the MCP side, use `skills/setup-zoom-mcp/SKILL.md`, which plans a Zoom MCP workflow for Claude. The plugin's bundled Zoom MCP server definition sits in a separate file, `.mcp.json`, with notes on the bundled connectors in `CONNECTORS.md`.